# Questions about MCP server configuration in Claude Code

**What do MCP servers do for Claude Code?**
Model Context Protocol (MCP) servers connect Claude to external tools, such as databases, APIs and browsers.

**Where does a server for the whole team go?**
It goes in the project's `.mcp.json` file, which holds project-scoped servers that everyone on the team uses.

**Where does a server go if it is only for me?**
Personal servers that you want to keep to yourself are configured in `~/.claude.json`, in your home directory.

**What else is stored in `~/.claude.json`?**
Besides personal MCP servers, it contains account details, per-project trust decisions and UI toggles. Claude Code reads it at session start for your preferences and servers. It also writes to the file in two situations: when you change a global config option in `/config`, and when you trust a project folder.

**A teammate added a server to `.mcp.json`. When does it load for me?**
In interactive sessions, the servers from that file that you have approved load as the session begins. Approval is the condition, so check it first if a listed server does not appear.

**Are all of a server's tool definitions loaded at the start?**
Not by default. The tool schemas are deferred, and Claude Code brings them in on demand through tool search.